**Steering the amount of reasoning without a token budget**

On Claude Opus 5 and Claude Sonnet 5, a developer building on Amazon Bedrock has no manual thinking budget to adjust, since adaptive thinking lets the model allocate its own reasoning. Influencing that allocation is still possible. The control for it is the effort parameter, which is used together with adaptive thinking and replaces the manual token budget. Its level is soft guidance, so it steers how much Claude thinks while the model continues to make the allocation for each request.